**Downloading October again changes nothing**

A film studio's analyst sees a step up in Cowork's connector calls in mid-November 2026 and reruns the October export, hoping the older figures have been corrected. They come back the same.

The studio runs Cowork sessions in the cloud, meaning in Anthropic-managed environments instead of on each user's machine. In Claude Enterprise Analytics API user activity, `connectors_used_count` counts successful connector calls made in those sessions, but for dates before November 9, 2026, it leaves out most of them. Earlier dates are not restated, so no rerun fills them in. The count rises on November 9 even when staff behave exactly as before.

Both `cowork_metrics` and `chat_cowork_unified_metrics.sessions` are affected. The analyst splits the series at November 9 and avoids comparing totals from one side with totals from the other.